A paralegal picks up a contract file from a colleague on leave and can't tell whether the liability question ever went to anyone senior. The escalation-flagger skill in Anthropic's claude-for-legal commercial-legal plugin guards against that gap with its final workflow step, recording the escalation.

Where the record goes depends on the team's tools. If the team uses a ticket system or CLM approval workflows, the escalation is logged there. If it has neither, the review memo gets a note stating that the escalation was sent, who received it and when. The stated aim is that the next person who reads the memo should see the status, which here would tell the paralegal whether the question is already with an approver.